Why would one of Anthropic's roles be allowed to write, read and delete, all in the same folder? A developer for a public library's Claude book-recommendation kiosk raises this after reading the policies on the library's new bucket.

The role ends in `verify`, and the folder is `verify/`, where test objects go. It is one of seven IAM roles used by customer-owned storage on Amazon S3, a feature of Enterprise Frontier Safeguards (EFS, in beta). Under `verify/`, the role writes, reads and deletes test objects and their versions, and lists object versions there.

It has a few read-side rights as well. It reads the bucket's configuration, lists `inventory/`, and can read the inventory report manifests under `inventory/`. On the bucket's KMS key it holds `kms:GenerateDataKey`, `kms:Decrypt` and `kms:DescribeKey`.